About half of the planting plans that Claude created in a landscaping firm's chats download correctly, and the rest fail with a 400. The developer sends every identifier to the same file route and notices that the failures share a longer prefix.

In the Claude Compliance API, a chat message's `generated_files` array holds IDs in two forms, and the two endpoint families treat them differently:

| ID form in `generated_files` | `/v1/compliance/apps/chats/generated-files/*` | `/v1/compliance/apps/chats/files/*` |
| --- | --- | --- |
| `claude_file_...` | Accepted | Accepted |
| `claude_gen_file_...` | Accepted | Rejected |

The failing downloads are `claude_gen_file_...` IDs sent to the file endpoints, which answer with `invalid_request_error`. For content or metadata, the developer sends every ID from `generated_files` to the generated-file endpoints, which accept both forms, so no prefix check is required.